**Q: First time using the code execution tool with Claude's API. Where do I find what the code printed, and why does the `content` array have only IDs in it?**

Open the `code_execution_result` block, which sits inside a `code_execution_tool_result` in the beta Messages API response (`POST /v1/messages`). Standard output is in the `stdout` string, standard error is in the `stderr` string, and `return_code` is a number. The block's `content` array is separate from the printed text: its items are `code_execution_output` blocks, and each carries a `file_id` string. An example with a placeholder ID:

```json
{
  "type": "code_execution_result",
  "stdout": "42\n",
  "stderr": "",
  "return_code": 0,
  "content": [{"type": "code_execution_output", "file_id": "..."}]
}
```